**Giving each hand-written worker its own stable identity**

Every custom self-hosted worker for Claude Managed Agents (beta) on Claude Models on Google Cloud (Anthropic managed) should have an identifier that is unique among workers and unchanged from one poll to the next. A worker that polls without sending the identifier is left out of the `workers_polling` count that confirms the connection. The identifier travels in the `Anthropic-Worker-ID` header each time the worker polls for work.